**What does OpenTelemetry cover on the Google managed offering?**

*We're on Claude Models on Google Cloud, the Google managed flavor. I'm filling in an observability plan: what can I promise for Claude tracing?*

You can promise Messages API tracing. Claude Models on Google Cloud (Google managed) supports OpenTelemetry, the vendor-neutral tracing standard, for the Messages API, and that support extends to all models. Leave Managed Agents out of the plan, since it isn't listed as supported for tracing on this platform. Check the label in parentheses when you compare notes with other teams: the similarly named Claude Models on Google Cloud (Anthropic managed) does list Managed Agents tracing in addition to the Messages API.